To make onboarding feel instant, a crowdfunding-page writer does two things at once when a customer clicks "Use our Claude account": it fires the request that starts the approval, and it moves the browser toward the approval page without waiting for the answer.

The redirect has to wait. That opening request is the pushed authorization request, the start of the approval flow in Linked billing, a beta feature of Claude Platform. In that flow a customer approves the app once, creating a connection between their Claude organization and one of the app's user profiles. The rule for a failure is firm: if the pushed authorization request fails, don't redirect the browser.

The developer makes the two steps sequential. The handler waits for the result and redirects only on success. On failure, the customer stays on the app's own page, where the app can show an error.